**One tool for both products and suppliers?**

*I expected the inventory agent tutorial to define separate product and supplier lookups. How does it get by with one, and how do I read the argument that Claude passes?*

Anthropic's Python example for the Claude API defines a single tool, `get_record`, that returns either kind of record by ID. MUG-7 is a product ID and SUP-2 is a supplier ID, and both go through the same parameter:

```python
get_record: ToolParam = {
    "name": "get_record",
    "description": "Get a product or supplier record by ID.",
    "input_schema": {
        "type": "object",
        "properties": {"id": {"type": "string"}},
        "required": ["id"],
    },
}
```

The `input_schema` is an object whose only property, `id`, is a required string. When a response contains a `tool_use` block, the code reads the value as `block.input["id"]`.